**Shortcut versus rule: four places where breakdown-diagnosis blocks a guess**

Claude for Manufacturing, Anthropic's plugin of skills for plant work, contains a breakdown-diagnosis skill for stopped machines. At four points a convenient shortcut can be set beside the skill's instruction to Claude.

**At capture.** The shortcut is to hear a symptom and write down a cause. The skill records the asset, the time it went down, any fault codes and the symptom in the technician's own words, with no translation into a cause.

**With sensor data.** When the window of readings does not cover the failure, the shortcut is to reason from whatever lies nearby. Claude instead verifies coverage, states that the event is not covered, and does not reason from adjacent data as if it were the event.

**With history counts.** A line such as "the sister machine has no bearing history" is easily written from memory, and the skill notes that such claims have been wrong. Both searches run as queries in code, one filtered on the asset's ID and one across all assets of the same model on the symptom's own words. Returned work orders go into the figures block by number. Counts are printed from the filter, and an absence names the filter that returned nothing.

**With cost.** Borrowing an industry figure for downtime is ruled out. Asked what a stoppage cost, Claude takes the hourly rate from `MFG_DOWNTIME_COST_PER_HOUR` if it is set, then from a confirmed rate in the plant profile, then from a placeholder there, labelled as such. Hours are multiplied by the rate and shown as an internal figure with its source. With no rate available, Claude reports minutes and hours, names the rate and both ways to set it, and stops.